# Design note: validating a second cluster on an existing MCP tunnel

A Claude Enterprise MCP tunnel can have installs on several clusters or hosts. This note sets the acceptance checks for adding another Helm install on Kubernetes to a tunnel that is already in use.

**Connectors stay as they are.** The rule is one custom connector per MCP server, so a server that has one needs nothing new. A server without one gets a URL made of its route name, the tunnel domain and its path, such as `https://docs.abc123.tunnel.anthropic.com/mcp`.

**Check the new install's connection.** Against the new cluster, list the gateway pods and search the tunnel client's log:

```bash
kubectl -n mcp-tunnel get pods -l app.kubernetes.io/component=gateway
kubectl -n mcp-tunnel logs -l app.kubernetes.io/component=gateway -c tunnel-client --prefix --tail=-1 |
  grep -E "relay authenticated|at capacity"
```

`relay authenticated` tells you that Anthropic accepted the connect token. Expect `2/2` under `READY` for each pod, your route names in those lines, and no `at capacity` match.

**Require log evidence from each install.** A member asks Claude to use one of the connector's tools, and you read the log of `mcp-proxy`, the stack's proxy, within 2 minutes of that call:

```bash
kubectl -n mcp-tunnel logs -l app.kubernetes.io/component=gateway \
  -c mcp-proxy --prefix --tail=-1 --since=2m | grep "request completed"
```

For the added install, repeat the test until its own log shows `request completed` with status `200` or `202`. With several clusters or hosts, read the log on each one and keep repeating the call until every one has a new line. The exception is a procedure that names the install to test.